**Claude Tag connectors and channel access**

Claude Tag connectors extend a session's reach into an organization's own systems. An organization admin applies the access at one of three scopes: all of Slack, one workspace, or a single channel. The admin can do so directly or through a bundle. Two consequences follow. The same request to @Claude can accomplish more in one channel than in another, and everyone in a given channel works with the same capability.